**`/status` when a problem persists in a clean Claude Code session**

`/status` shows the active settings sources in Claude Code, including whether managed settings are in effect. Run it when a problem persists in a clean-configuration session, meaning one started from an empty directory with `CLAUDE_CONFIG_DIR` set to a fresh directory and `--setting-sources user` passed. Persistence there means that the cause lies outside your user and project configuration. Besides checking for managed settings, look through your shell for environment variables.